An Enterprise admin who wants the organization to brainstorm with Claude on a shared board has to enable the feature first, by going to Organization settings > Artifacts and turning it on. Team plans need no such step, since the feature starts out enabled there. Anthropic's changelog of November 10, 2026 gives these defaults for the Claude Whiteboards beta.